`fill_form.py` and `validate.py` are examples of executable scripts bundled in an Agent Skill, a directory of instructions, code and reference materials that Claude uses on Claude Platform. Claude runs such a script with bash, and the result is a deterministic operation. The script's code is not loaded into the context window in the process. Of the three content types that a Skill can hold (instructions, code and resources), code is the one whose strength is reliability.